Pitch, a presentation plugin listed in the Claude marketplace, includes five tools for workspace information:

- `get-workspace-info`
- `get-teamspace`
- `list-teamspaces`
- `list-folders`
- `list-workspace-members`

The plugin also offers two further tools, `get-job` and `list-pitch-skills`. Organizing the user's workspace is one of the abilities that Pitch's listing names alongside building decks and tracking engagement.